**Q: I heard every Claude Code plugin needs at least one command. Mine would only contain skills, so do I have to add a dummy command?**

No dummy command is needed. The plugin-structure skill in Anthropic's plugin-dev plugin describes a skill-focused plugin pattern, a plugin that provides only skills. It consists of the manifest at `.claude-plugin/plugin.json` plus a `skills/` directory. Each skill gets its own subdirectory under `skills/`, and each subdirectory contains its own `SKILL.md`.

The skill's example has two skills, so the files are:

- `.claude-plugin/plugin.json`
- `skills/skill-one/SKILL.md`
- `skills/skill-two/SKILL.md`

That layout has no `commands/`, `agents/` or `hooks/` directory at all.